**File transfers settings on Claude Team and Enterprise plans**

The File transfers settings under Organization settings > Connectors control whether Claude can send files to connected apps and save files from them (beta). On Team and Enterprise plans both are off by default. Owners and Primary Owners turn on "File uploads to connectors," "File downloads from connectors," or both, then ask users to start a new chat or Claude Code session. Each setting applies to the whole organization, and blocked connector tools stay blocked. In chats, members also need "Chat and Cowork unified," in Organization settings > Capabilities.